Karim's Python program calls the Claude API, and he tests it in Claude Code cloud sessions. He saved his Console API key on the cloud environment for the host `api.anthropic.com`, yet the requests still go out without it.

The behavior is by design. Karim added a network secret, which Anthropic's agent proxy normally attaches to requests whose host matches the secret's list. The proxy never attaches an added secret to requests for the Anthropic API or for certain public package registries. These hosts are:

* `api.anthropic.com`
* `registry.npmjs.org`
* `jsr.io`
* `npm.jsr.io`
* `pypi.org`
* `files.pythonhosted.org`
* `index.crates.io`
* `proxy.golang.org`

Listing any of them on a secret doesn't get the key sent. The same holds for a teammate who stores an npm token for `registry.npmjs.org` or a PyPI token for `pypi.org`.